Before adopting an open-source benchmark for a knitting-pattern converter that calls the Claude API, a developer drafts a page of review notes from the project's README. He has not yet executed anything.

An eval audit begins one step earlier, by establishing that the eval runs. Either execute it end-to-end on a handful of cases or find a recent results file. A surprising number of debates about eval quality turn out to concern code that does not currently run.

Once it runs, every check is made against the actual code, config and data. The README describes the eval, but it is not the thing under audit. For the converter, that means opening the script that runs the cases, the settings it loads, the scoring function and the patterns in the test file.